**The token names my domain instead of my MCP endpoint**

Kofi's support-ticket connector lives at `https://mcp.example.com/v1`, yet automatic sign-ins from Claude fail, and his logs show the `resource` claim holding only `https://mcp.example.com`.

He is using Enterprise Managed Auth (Claude Team and Enterprise plans), where Claude presents a signed identity assertion to his authorization server. The `resource` claim names the MCP server that the access token is for. In Claude-issued assertions, Claude takes it from the `resource` value in that server's Protected Resource Metadata. Claude falls back to the origin of the server's URL in three cases: it can't fetch the metadata, the value has a query, or the value names another server. An origin that Kofi doesn't publish fails the Resource check.

He confirms that Claude can fetch the metadata and that its `resource` has no query and names this server.